A platform lead, Grace, is sorting three needs. She wants a side investigation handled without filling her main session, several sessions working on one big task from her terminal, and an ongoing stream of tickets coordinated for her.

Claude Code has a feature for each. A subagent runs inside one session, does a side task in its own context window, and returns a summary to that session, which suits the investigation. An agent team is one terminal session that starts teammate sessions for a single task, which suits the big job. For the ticket stream, Grace creates a project (Projects, in public beta on Pro, Max, Ultra, Team, and Enterprise plans). Its threads are whole sessions that Claude starts and that report back to the project conversation. A thread can still use subagents for its own side tasks.